Why does Claude pricing show no separate fee for refreshing a cached prompt prefix? A read from the prompt cache refreshes the prefix as part of the same operation, so Anthropic prices the two together as "Cache hits and refreshes." That category sits beside four others: base input tokens, writes to the 5-minute prompt cache, writes to the 1-hour prompt cache, and output tokens. All five are quoted in US dollars per million tokens, abbreviated MTok.